A developer is building a research assistant for a materials lab on Claude Managed Agents. The agent keeps citing hobbyist forums, and the developer has been filtering its answers afterward with a list of trusted site names.

Managed Agents can enforce the restriction at the tool itself. An agent's built-in tools come from the agent toolset, an item in `tools` whose type is `agent_toolset_20260401`. Its `configs` array holds per-tool entries, and a domain list placed on the `web_search` or `web_fetch` entry decides which sites that tool can reach. Managed Agents uses the beta header `managed-agents-2026-04-01`.

This Python value goes in the `tools` argument of `client.beta.agents.create`:

```python
tools=[
    {
        "type": "agent_toolset_20260401",
        "configs": [
            {"name": "web_search", "allowed_domains": ["arxiv.org"]},
            {"name": "web_fetch", "allowed_domains": ["arxiv.org"]},
        ],
    }
]
```

With both entries in place, search results from the forums are omitted and fetches of forum pages return an error result.